**Region inference, API keys and Mantle on Amazon Bedrock**

Python developers who want the AWS Region worked out automatically for Amazon Bedrock have had that behavior since 2025-07-01, when Anthropic's Python SDK reached 0.56.0. Those who authenticate to Bedrock with an API key depend on a later release, 0.88.0, from 2026-04-01. Anyone looking for the Bedrock Mantle client will first find it in 0.91.0, which came out on 2026-04-07. An installation older than 0.88.0 has neither API key authentication nor the Mantle client.